Sensitivity label blocking, in beta for Claude Enterprise plans, lets an Owner or Primary Owner connect a Microsoft Entra tenant and choose Microsoft Purview sensitivity labels from a list. Each Claude organization can connect one tenant. Claude then doesn't work with content carrying the chosen labels in the Microsoft 365 connector or in Claude for Excel, PowerPoint, Word, and Outlook, even when the user can normally open that content. The feature leaves people's Microsoft 365 permissions as they are. Because some files and surfaces aren't covered, it shouldn't replace the organization's own access controls.